A scientist who has already written a Problem Ideation Document with Skill 1 and now wants to know how risky the project is moves on to an analysis of its assumptions, so that risk can be identified, measured and managed in an orderly way. That next step is Skill 2, named Risk Assessment and Assumption Analysis. It sits inside the scientific-problem-selection skill of the Bio-Research plugin, which Anthropic publishes in the knowledge-work-plugins repository on GitHub.